# How to prepare MCP servers, plugins and skills for a Claude Desktop update

Work through these checks on your managed configuration when moving computers across the releases of December 4 to 10, 2026.

1. **Compare each MCP server's address with its sign-in address.** In v18.35363.2 (2026-12-04, which also covers 18.35363.0), the `headers` and `headersHelper` output of a `managedMcpServers` entry began going only to the scheme, host and port in its `url`. When sign-in lives elsewhere and depends on those headers, either serve it from the same scheme, host and port or exempt it at the gateway. Finish this before computers update.

2. **Read every `toolPolicy` for exact names.** Release v18.57950.1 (2026-12-08) gave an exact-name `allow` priority over a wildcard `ask` like `"*"` in Chat and Cowork. For the built-in Microsoft 365 connector, an `allow` on a tool for sending mail, changing events or posting in Teams counts if it is delivered by device management or the Admin Console.

3. **List the marketplaces that install automatically.** Under `allowedPluginMarketplaces`, v18.57950.1 dropped the commit SHA requirement for a private-repository marketplace with a credential and automatic installation, and such a marketplace then followed the newest version. Release v19.9903.0 (2026-12-10) did the same for automatic entries on your own server and for four of Anthropic's marketplaces. To stop one from installing, set `installationPreference` to `available`.

4. **Check the model list if your skills are large.** With v18.35363.2, the scan behind `skillScanningEnabled` accepted just under 1 MB of text across one or several files, provided that `inferenceModels` includes Claude Opus 5.5 or Claude Sonnet 5.5 and that the model's entry does not set `supports1m` to `false`. Add `behavesAs` to a model that you list under another name.